The implementation workflow in plugin-dev's skill-development skill opens with two planning steps that come before any file is created. Step 1, "Understand use cases", asks the author of a Claude Code plugin skill to identify concrete examples of how the skill will be used. Step 2, "Plan resources", asks which scripts (executable code), references (documentation loaded as needed) and examples the skill needs. Directory creation follows as step 3.